**Q: Who is the Claude Code zero-data-retention guide actually written for? I can't tell if it's general or plan-specific.**

It is specific to Claude Enterprise. The guide at code.claude.com/docs/en/zero-data-retention gives the full details of ZDR (zero data retention) for Claude Code on Claude Enterprise, including which features are disabled and how to request enablement, and it applies only to Claude Enterprise organizations.

It doesn't describe the Legacy ZDR arrangement for the Claude API. That arrangement is a separate offering, and it covers Claude Code when the tool runs on pay-as-you-go API keys from a Commercial organization that has Legacy ZDR. Identify how your team accesses Claude Code first, then use the guide only if the answer is Claude Enterprise.